**Must an MCP tunnel exist before I provision it? I thought the `tnl_` ID was mandatory input.**

The ID is optional. When `setup init` runs with neither the `--tunnel-id` flag nor the `TUNNEL_ID` environment variable, it creates a new tunnel for you. Re-runs behave differently: if the output destination already holds a tunnel ID, the command reuses that ID instead of creating another tunnel. Pass an ID when you want to attach to a tunnel that already exists:

```bash
docker compose run --rm setup init --tunnel-id=tnl_... --output=dir:/path
```

Fill in your real `tnl_...` value and directory, and supply the required API base URL through `--api-url` or `API_URL`. This covers MCP tunnels on Claude Platform, currently a research preview.